Priya, a data analyst, has Claude Code build a rough chart page from half-cleaned numbers. The page appears at a claude.ai address, and she wonders whether her coworkers can already see the unfinished draft.

They can't. The page is a Claude Code artifact, a live web page published from her session, and an artifact stays private to the person who created it until that person shares it. When the numbers are ready, Priya opens the artifact in her browser and shares it from the page header. An artifact has three possible audiences: she can keep it private, share it with her organization, or publish it to a public link. Going public changes how later edits work: outside `bypassPermissions` mode, Claude Code asks at least once per conversation before changing a publicly shared artifact (in auto mode, the classifier reviews the publish).